An agricultural co-op's monitoring shows successful certificate renewals for the link between Claude and its grain pricing server. The administrator takes this as evidence that the whole certificate chain is in good shape.

Those renewals cover less than he thinks. In an MCP tunnel for Claude Enterprise with a setup token or your own certificate authority (CA), the daily renewal signs the server certificate with the install's CA, but it does not look at when that CA expires. An expired CA makes requests through the tunnel fail.

The CA's date needs its own check on the tunnel's page, which an Owner or Primary Owner opens from **Organization settings > Tunnels** in claude.ai. A CA created by setup must be replaced before that date. With **Your own CA**, replacement is due more than 90 days early.